Two analysts compare notes. On Wei's laptop, a Claude Code Bash command that feeds a file in with `< file` goes through a permission check on that file. On Carla's laptop, updated a day later, it does not behave that way.

Their versions explain the difference. Claude Code 2.1.232 (August 13, 2026) made Bash input redirections (`< file`) permission-checked like their argument spellings, where the file is passed as an argument, on all platforms. Claude Code 2.1.233 (August 14, 2026) reverted that change, and its notes said a narrower version would return in a later release. Each of them can run `claude --version`: 2.1.232 has the redirection check, and 2.1.233 has it removed.